**One Zoom RTMS Stream, Start to Finish**

This timeline follows a single Zoom RTMS media stream through a backend built on the patterns in the Zoom plugin's RTMS lifecycle flow document (a partner-built plugin in anthropics/knowledge-work-plugins). The stream's `rtms_stream_id` is `stream123==`, and the backend keeps a Map called `activeSessions` that is keyed by stream ID.

1. **The start event arrives.** Zoom sends `meeting.rtms_started`. The handler `handleRTMSStarted` finds that `activeSessions.has(streamId)` is false.

2. **The session is recorded, then connected.** Before calling `connectToRTMS(payload)`, the handler stores an entry with a `startTime` and an `idValue`. Because this is a meeting, `payload.meeting_uuid || payload.session_id` yields the `meeting_uuid`, as it would for a webinar. A Video SDK session would store its `session_id` instead.

3. **A second start event names the same stream.** This time `activeSessions.has(streamId)` is true, so the handler logs 'Already connected to this stream, ignoring' and returns without connecting.

4. **The backend chooses to end the stream.** This step is optional. It looks up the signaling WebSocket, the stream's control channel, and sends `STREAM_CLOSE_REQ`:

```javascript
function closeStream(streamId) {
  const signalingWs = signalingConnections.get(streamId);
  if (!signalingWs) return;

  signalingWs.send(JSON.stringify({
    msg_type: 21, // STREAM_CLOSE_REQ
    rtms_stream_id: streamId
  }));
}
```

5. **RTMS answers.** The expected reply is `STREAM_CLOSE_RESP`, followed by normal teardown of the sockets.

6. **The record is cleared.** When the stop handler `handleRTMSStopped` runs, it calls `activeSessions.delete(streamId)` and carries out the remaining cleanup.